A caterer spent a conversation explaining exactly which numbers she wants each week, and she has no intention of explaining them again next Monday.

The report-builder skill in Anthropic's Small Business plugin makes a report recurring by saving its definition. Claude appends the spec, meaning the resolved metrics, grouping, comparison, period and cadence, to `reference/saved_reports.md`, along with the date it was created and the cadence.

That write can fail, because the skill folder is read-only in most installed runtimes. When the file can't be written, the skill tells Claude to put the definition in `report-definitions.md` in the owner's working directory and to say where it went. The skill treats a save that failed silently as the same bug as never saving. At the start of a request, it checks both files for an existing definition.